**Q: What does Anthropic really do when I hit the validate endpoint for an external key? I assumed it just checked that the config was formatted properly and answered instantly.**

It does more than inspect the config. When you call the Claude API's Validate External Key endpoint, `POST /v1/organizations/external_keys/{external_key_id}/validate`, Anthropic runs a real encrypt/decrypt roundtrip against the KMS (key management service) key that the config names. Anthropic waits up to 30 seconds for the result of that roundtrip, so the response may take a while to arrive. If the roundtrip succeeds, the response has `status` set to `success`. If the roundtrip fails, or the wait times out, `status` is `failure` and an error message comes with it.